**Which security guide covers servers on staff laptops?**

Priya manages IT for a small architecture firm. Her designers have started adding helper programs to their AI assistant, and the security reading she finds is all about login flows and tokens, not laptops.

Those helpers are Model Context Protocol (MCP) servers, and she needs the MCP Local Server Security guide (docs version 2026-07-28). It covers servers running on a laptop or workstation that you or your organization's users control, typically launched over the stdio (standard input and output) transport.

Several topics fall outside it: hardening remote or hosted servers, attackers with physical access to the machine, targeted nation-state attacks, and protocol-level attacks. The protocol threat model includes OAuth flows, token handling, state handle hijacking and confused deputy attacks. For those, Priya should read MCP's Authorization and Security Best Practices pages.